**Checking that a correction was saved**

After fixing an entry in a Claude Managed Agents memory store (beta), a developer can read the entry back to see its newest state in full. Past snapshots aren't what this check needs; those belong to the memory version endpoints and their retained history. The request that always gives the latest version is `GET /v1/memory_stores/{memory_store_id}/memories/{memory_id}`, which the Python SDK wraps as `memories.retrieve()`. For the memory `mem` in `store`:

```python
retrieved = client.beta.memory_stores.memories.retrieve(
    mem.id,
    memory_store_id=store.id,
)
print(retrieved.content)
```